The GEO/SRA Data Acquisition guide in the nextflow-development skill of Anthropic's bio-research plugin is laid out in five numbered steps. Step 1 fetches study information, Step 2 reviews sample groups, Step 3 downloads FASTQ files (the raw sequencing data), Step 4 generates a samplesheet, and Step 5 runs the nf-core pipeline. Together they carry a study from NCBI GEO/SRA to pipeline execution.